**Q: Does the ai-governance-legal setup ask about live dealings with regulators?**

It does, under the heading "Open regulatory matters." The cold-start interview for the ai-governance-legal plugin, found in Anthropic's claude-for-legal GitHub repository, raises two points there. The first is phrased as "Any regulator who knows you by name?" and covers investigations, voluntary commitments and consent orders relating to AI. The second concerns pending procurement requirements, with government contracts that require AI certifications given as the example. Both come up in Part 2 of the interview, which maps the company's regulatory footprint.